Kenji runs the infrastructure for a team whose agent needs to read transaction records from MongoDB Atlas. The team's first idea was to give the agent's sandbox a connection string and let it query the cluster itself. Kenji would rather have every query pass through the team's own application.

Claude Managed Agents supports this with a cloud environment that has limited networking. In the Python SDK, the call sits under the `client.beta` namespace:

```python
environment = client.beta.environments.create(
    name="fraud-review-env", config={"type": "cloud", "networking": {"type": "limited"}}
)
```

The Claude Cookbook's MongoDB Atlas fraud-review example uses this configuration so that the agent reaches MongoDB only through the host-side custom-tool round-trip. In that round-trip, the agent calls a custom tool, the application runs the `pymongo` query in its own process, and the application sends the result back to the session. The database credential stays out of the agent's context and its sandbox.